Each time a shopper photographs a wine label, a pairing app makes one live Claude call in its production workspace. Its role should do that and little else.

Claude Platform on AWS supports this with a custom IAM policy for synchronous inference on a single workspace. Five actions are allowed, and `Resource` is the workspace ARN:

```json
{
  "Version": "2012-10-17",
  "Statement": [
    {
      "Effect": "Allow",
      "Action": [
        "aws-external-anthropic:CreateInference",
        "aws-external-anthropic:CountTokens",
        "aws-external-anthropic:GetModel",
        "aws-external-anthropic:ListModels",
        "aws-external-anthropic:GetWorkspace"
      ],
      "Resource": "arn:aws:aws-external-anthropic:us-west-2:123456789012:workspace/wrkspc_01AbCdEf23GhIj"
    }
  ]
}
```

The role can send messages, count tokens, look up models and read its workspace. This one statement suffices only when requests use AWS SigV4 authentication. If the app authenticates with an API key, it needs a separate `Allow` statement for `aws-external-anthropic:CallWithBearerToken` with `Resource: "*"`, since that action does not bind to a workspace ARN.